PauseDeployment and UnpauseDeployment form a reversible pair in Claude Managed Agents (beta) for suspending and resuming a scheduled deployment, which is an agent run on a cron schedule.

```
POST /v1/deployments/{deployment_id}/pause
POST /v1/deployments/{deployment_id}/unpause
```

The first call suppresses scheduled triggers, though manual runs stay allowed. The second brings the schedule back, starting with the next occurrence. There is no backfill: occurrences that fell inside the pause are not replayed when the schedule resumes.